After a publisher added safeguards to its internal manuscript-tagging tool, Anthropic charged nothing for them, yet new storage and transfer lines appeared on the cloud bill. The developer who owns the tool has to explain where they came from.

Both observations match how Enterprise Frontier Safeguards (EFS, in beta) is priced on Claude Platform. Anthropic doesn't charge for EFS. The bucket belongs to the publisher, though, so the cloud provider bills for storage, reads, writes, and key operations, plus any applicable network transfer.

The transfer line has a specific cause worth checking. Anthropic reads and writes the bucket from its own regions, which can affect network transfer costs. That is one reason to choose the cloud account and region before starting setup. For a bucket on Amazon S3, Anthropic recommends `us-east-1`.